One developer working alone, one week, and a national legal platform meant for 280 million Indonesians: these are the figures in the description of a Code w/ Claude 2026 Tokyo session. That description names Claude Code as the tool used and the Claude Code Hackathon as the setting. The session it introduces was given by Ilham Firdausi Putra of Pasal.id.